**Who approves shell commands while Claude plans**

During planning in Claude Code, you may not be asked about shell commands because a classifier model is reviewing them for you. Some critical-path removals fall outside that review. Two conditions produce this behavior in plan mode: auto mode is available to the session, and the `useAutoModeDuringPlan` setting is on, which is its default. It doesn't describe an interactive terminal session with bypass permissions available, since that case is matched first. Starting February 16, 2027, certain sessions (v2.1.348 or later) can see permission prompts in place of the review.